The `--transform-error` flag mirrors `--transform` on the failure path of Anthropic's `ant` CLI: where `--transform` extracts fields from a successful Claude API response, `--transform-error` extracts them from an error. Given the path `error.message` and `-r`, it yields just the error message. A retrieve call for a Claude Managed Agents agent (beta) with a made-up ID shows the effect:

```sh
ant beta:agents retrieve --agent-id bogus --transform-error error.message -r
```